**Q: My cleanup script deletes sessions as soon as the agent finishes. Now some memory updates seem to be missing. Is that related? I'm using self-hosted Claude Managed Agents.**

It could well be. Deleting a session loses any changes to memory stores that the session's sandbox hasn't saved yet. If your script deletes a session while such changes are still unsaved, they're gone.

Change the order of the cleanup so that it archives the session before deleting it. Archiving first gives the sandbox time to save its changes to memory stores. The sequence for self-hosted Claude Managed Agents becomes archive, allow time for the save, and then delete.